A factory's maintenance server offers Claude forty tools with no sign-in, and any machine on the office network can reach it. The developer reasoned that the encrypted link to Anthropic covered everything.

A Claude Enterprise MCP tunnel encrypts the hop from Anthropic to the proxy in the factory's network, but it leaves three duties to the organization:

- Require OAuth on each MCP server. The tunnel doesn't authenticate to those servers, and Claude can call a route on behalf of any member.
- Limit each MCP server to the tools that its purpose requires.
- Restrict network access to the proxy and the MCP servers. The proxy doesn't authenticate its caller, so any process that can reach it can reach the servers.

For the factory, that means adding OAuth sign-in, removing the tools that maintenance work doesn't need, and narrowing which machines can reach the proxy and the server.